Usage of Claude Design and Claude Science by each member of a Claude Enterprise organization is tracked separately in the Claude API's List User Activity response (`GET /v1/organizations/analytics/users`, beta, `read:analytics` key). Both products show `message_count` and `distinct_session_count` in the example response. Claude Design adds project counts, `distinct_projects_created_count` and `distinct_projects_used_count`, in the object named `design_metrics`. Claude Science instead adds `delegation_count`, `remote_compute_job_count` and `skills_used_count`, and its object is named `science_metrics`.